**MCP Apps in Claude: the sandboxed iframe**

An MCP App is a widget that Claude renders inside a sandboxed iframe in the conversation. Claude places frames between that widget and the chat surface, and each of them already has a transparent background. The conversation therefore shows through behind the widget, on one condition: the app's own document must not paint over it. An opaque background set by the app's HTML hides the chat surface even though Claude's surrounding frames are see-through.